**`404` on a repeated delete in the Plugins API**

`404` can signal success in the Claude Enterprise Plugins API. After a `500`, a `503`, or a lost response, you might repeat a request that deletes a plugin or removes an installation setting, the setting that controls who can use an organization-owned plugin. The repeat returns `404` if the first request succeeded. Treat that as success if the IDs in the request are right.